`country` and `timezone` are two fields of `user_location`, the object that localizes results for the Claude API web search tool, and each follows a standard format. `country` takes a two-letter ISO 3166-1 alpha-2 code such as `US`, and an unsupported code causes the API to return a 400 error. `timezone` takes an IANA time zone ID, for example `America/Los_Angeles`.

```json
{"type": "approximate", "country": "US", "timezone": "America/Los_Angeles"}
```